# Questions and answers: payload shapes in the Zoom Video SDK for Web

**Where do these examples come from?**
They come from the event-handling guide in the video-sdk skill of the Zoom plugin, a partner-built Claude plugin in Anthropic's knowledge-work-plugins GitHub repository. The guide lists connection, participant, video, audio and screen share events as "Critical Events (Must Handle)" and says they are essential for any Video SDK application.

**Do all of these events deliver the same kind of payload?**
No. A payload is the data passed to an event's callback, and it is an array for some events and an object with named fields for others.

**Which handlers loop over an array?**
The participant handlers do. `user-added` (someone joined), `user-removed` (someone left) and `user-updated` (a name, mute status, video status or similar detail changed) each receive an array of participants. The examples use `payload.forEach(user => ...)` and read fields such as `user.userId` and `user.displayName`.

**Which array has a meaningful order?**
The `active-speaker` payload is sorted by volume, loudest first. After checking `payload.length > 0`, an app highlights the participant identified by `payload[0].userId`.

**What does an object payload look like?**
`active-share-change`, which fires when someone starts or stops screen sharing, delivers `{ state, userId }`. An 'Active' state leads the app to attach the share view, and any other state leads it to detach and hide the view:

```javascript
client.on('active-share-change', async (payload) => {
  const { state, userId } = payload;

  if (state === 'Active') {
    console.log('User', userId, 'started sharing');
    const element = await stream.attachShareView(userId);
    document.getElementById('share-container').appendChild(element);
    showShareView();
  } else {
    console.log('Sharing stopped');
    await stream.detachShareView(userId);
    hideShareView();
  }
});
```